A backend developer's import job crashes with a missing-key error on some records of newly started Claude Code work. The code assumes that every record names both an agent and a project.

Neither field is guaranteed. The records are `ccr_session_created` activities from the Compliance API endpoint `GET /v1/compliance/activities`, each marking the creation of a Claude Code session, which is one coding interaction with Claude.

`agent_id`, with values like "cagt_01HX...", names the Claude Code agent attached to the session. It is omitted when the session was created without an agent. `claude_project_id`, with values like "claude_proj_01HX...", names the Claude project given when the session was created, and it is omitted when none was named at that time.

Both fields are typed as optional string or null. The fix is to accept a missing or null value for each and key the row on `session_id`.